**On Kubernetes, can I just recreate the Secret to swap out the sample server API key for self-hosted Claude Managed Agents?**

Edit the one value instead. The `cma-server-keys` Secret also holds your encryption key, so change only `CMA_SERVER__API_KEY`. If your objects have the earlier names, the Secret is `cma-onprem-server`.

Do this on the running release, with clients and your own workers stopped and no session running. Save the server logs, since the restart erases them. Scale the server's Deployment to zero, and scale it back up when its pods are gone. Finally, give clients the new key and start them and your workers again. An upgrade from 0.17.0 or earlier needs this if the sample key is still in use.